An event-photography captioning service encodes each album name before attaching it to Claude API requests as a custom header. The encoding function returns raw binary data, and after an SDK upgrade the code that used to work throws an exception.

In the `anthropic` Python SDK 1.x, a `bytes` object as a header value raises, which is a breaking change from 0.x. Converting the value with `.decode()` resolves it:

```python
import base64

encoded = base64.b64encode(album_name.encode())   # bytes

# Before: raises on 1.x
extra_headers = {"X-Album": encoded}

# After
extra_headers = {"X-Album": encoded.decode()}
```

During an upgrade, it is worth tracing where each header value originates, in `default_headers` and `with_options(default_headers=...)` as well as `extra_headers`, because a variable holding `bytes` looks the same as any other at the call site.